Getting alerts only for important mail, while other messages are starred and labeled quietly, is shown by a listener (event-driven TypeScript script) in the email-agent demo of Anthropic's claude-agent-sdk-demos repository. For an email that Claude did not classify as spam, a `suggestedAction` of `"star"` triggers `context.starEmail(email.messageId)`. Each entry of `suggestedLabels`, when that array is present, goes to `context.addLabel(email.messageId, label)`. A high-priority `context.notify` message with the uppercased category, the subject and the reasoning is sent only if the classified priority is `"high"`. This logic is in the `smart_classifier` example.